**Q: Freedom Forever's permit email agent: what does it do, and at what volume?**

It is the solar installer's highest-volume deployment on Claude Agent SDK, the agent framework behind its production workflows. Anthropic's case study reports that the agent processed approximately 19,000 emails in its first month of production, handling communications from hundreds of utility companies. The system categorizes incoming messages into types such as inspection communications, receipt confirmations, payment requirements, correction requests and more. It also extracts the relevant data and takes appropriate action. Freedom Forever had previously handled these updates manually, which left backlogs that kept growing.